**We're building on the Claude Dreams API. Will we get the normal deprecation window before anything breaks?**

Don't count on one. The Dreams API is in research preview, which means its request and response shapes are volatile and may change without the deprecation period that applies to stable endpoints. The API runs dreams, asynchronous jobs that read a memory store and past sessions and write a reorganized version of the store. The warning covers what you send and what you get back, including calls like `POST /v1/dreams/{dream_id}/cancel` and the `BetaDream` object it returns. An integration that parses those fields may need updating when the shapes change, and you should plan for that to happen without a deprecation period.